**Claude's replies in my eval often contain markup in code fences. Is there a way to preview it in the report without extra wiring? I'm using the claude-api skill's report builder.**

With the full eval report viewer (`build-report.mjs`), that happens automatically for three fence languages. Fenced `html`, `svg` and `json` blocks inside an assistant turn's `content` get a "> Render" toggle. The exception is any turn that already has attachments: there the viewer suppresses the toggle, because the attachment is treated as the single source. The lite report (`build-report-lite.mjs`) inlines no transcripts and renders none of this. For a real output artifact, put the file in the turn's `attachments` rather than relying on the fenced block.